Gumroad has a flat structure in which team members, including customer support staff, contribute to product development. CEO Sahil Lavingia calls it "a unique model" that the company pioneered. According to Anthropic's case study on Gumroad and Claude, this structure fostered innovation but also created a need for tools that help non-technical staff contribute to technical tasks.